After moving her agent to a newer model, Marta finds that her progress panel stays empty. The agent still finishes its work, but no checklist items arrive.

The cause is a default in Claude Code, which the Python Agent SDK bundles. From Claude Code v2.1.268, the task-tracking tools (the four Task tools such as `TaskCreate`, or `TodoWrite` instead) come by default only on Claude Opus 4.7, Claude Sonnet 4.6, Claude Haiku 4.5 and earlier models. On other models, no `tool_use` blocks for them appear until the session opts in. Setting `CLAUDE_CODE_ENABLE_TODO_TOOLS` does that, in the options passed to `query()`:

```python
options = ClaudeAgentOptions(
    max_turns=20,
    permission_mode="acceptEdits",
    env={"CLAUDE_CODE_ENABLE_TODO_TOOLS": "1"},
)
```

In Python, `env` is merged on top of the inherited environment. Opting in is worthwhile only because Marta's application reads these tool calls; newer models track multi-step work without a written list.